When a person asks Claude about their own blood tests, the Bloodwork plugin has a skill intended for that case. It can read the person's reports stored in Bloodwork, follow one marker over time, and pull up the values that the lab flagged as high or low. The skill that does this is named `bloodwork-own-results`.